`ant beta:sessions connect` attaches your terminal to a Claude Managed Agents session and opens a chat view of it, where you can send messages to the agent. Pass the session's ID, here held in `SESSION_ID`, with the `ant` CLI pointed at your self-hosted server:

```bash
ant beta:sessions connect "$SESSION_ID"
```

The command needs an interactive terminal. Ctrl+C exits the chat without stopping the session, which keeps running.